A staff engineer has built up a personal set of Claude Code shortcuts and helper agents. One Monday none of them load, and `/goal` won't run either.

Both effects are expected under Claude Code's HIPAA settings example from the anthropics/claude-code repository, which his organization deployed as managed settings. The key `strictPluginOnlyCustomization` stops a developer's own skills, commands and agents from loading. The `/goal` command has a separate cause: it can't run while `allowManagedHooksOnly` is set, a key that helps make hooks come from managed settings.

Bundled skills and built-in agents still load, and his CLAUDE.md files and output styles aren't locked. The README lists these losses under "What developers lose" and advises administrators to tell developers about the changes before they deploy the file.